`policy-drafting`, an employment-legal plugin skill in Anthropic's anthropics/claude-for-legal repository, opens its workflow with a scoping step. It has Claude settle three questions before drafting an employment policy. The first is what the policy is for, such as remote work, parental leave or social media. The second is why it is needed now: a legal requirement, an incident, growth or a noticed gap. The third is whom it applies to, whether all employees, certain roles or certain locations.